Staff at a municipal swimming pool are still getting answers from their lane-booking assistant, although the developer's credential swap just failed. He is tempted to call it harmless and reboot the host before going home.

The assistant uses an MCP tunnel in Claude Enterprise, installed with Docker Compose. Replacing its connect token there means writing the new token to `data/connect-token` and briefly running a second tunnel client that reads it. When that second client fails, the old tunnel client keeps serving, which explains the working assistant.

The catch is the file. `data/connect-token` already holds the new token, and the old tunnel client reads the stored token if it restarts. The developer therefore recovers in the same shell: he removes the second tunnel client and, if he can't correct the cause immediately, stores the old token in `data/connect-token` again.